A board-game publisher builds a timeline of design work by listing all of its Claude Enterprise cloud sessions and grouping them by project. Designers notice two gaps: some older sessions, and the nightly Claude Code scheduled runs.

Both gaps match how the Compliance API remote session list (`GET /v1/compliance/apps/sessions/remote`) treats the new projects experience. An unfiltered listing skips project sessions that started before the Compliance API covered these projects for the organization. It also skips runs of the project's Claude Code scheduled tasks that have a session of their own.

Passing the project's ID in `project_ids[]`, on a request covering exactly one organization, lists the sessions from before coverage began. The filter can also return standalone scheduled runs that started on or after November 24, 2026.

One limit remains either way: sessions that started before November 13, 2026 can be absent, filtered or not.